A coding assistant's developer adds a rollback switch for an upgrade: if something looks wrong on Claude Fable 5.2, an ongoing session moves back to Claude Fable 5.1 with its message history intact. In testing, the rollback returns no errors, so it appears safe.

A clean response doesn't prove that the reasoning came along. A conversation's reasoning is carried in thinking blocks that get sent back with the history, and Claude Fable 5.1 can't read the thinking blocks of Claude Fable 5.2. Switching back to it drops the conversation's reasoning without raising an error.

Some other switches to or from Claude Fable 5.2 or Claude Mythos 5.2 behave the same way. Before moving a conversation in either direction, the developer should check whether that specific pair of models keeps the reasoning, since error monitoring won't reveal the loss.